Pointing `ant` requests at a different gateway URL on Claude Platform on AWS fails to take effect if you use the Anthropic CLI's general host settings, because `--base-url` and `ANTHROPIC_BASE_URL` go unused on that platform. The names that work carry `aws` in them: the flag `--aws-base-url` and the environment variable `ANTHROPIC_AWS_BASE_URL`. Either one overrides the AWS gateway URL. Claude Platform on AWS requires `ant` 1.42.0 or later, and `ant apply` requires a newer version there.